Claude for commerce, Anthropic's offering for building consumer and merchant AI agents, has safety patterns built in, according to Anthropic. The company describes them as the patterns "running today's largest commerce agents" and names three: pricing and availability accuracy, cart and refund authority limits, and escalation to a human.